Lucia, a data analyst, has a shell script that calls `claude -p` to summarize query results, plus a small Agent SDK program. Her company just adopted the Claude apps gateway, and she wonders whether each script needs a credential of its own.

Once she has signed in to the gateway, Claude Code sessions that start afterward and read the same stored credentials use the gateway session. That includes `claude -p` runs and Agent SDK sessions, and Claude Code applies the gateway policy to each of them.

The condition to watch is where the credentials live. They are kept per operating system account and `CLAUDE_CONFIG_DIR` directory. Lucia's scripts pick up her gateway sign-in when they run under the account she signed in from and use the same `CLAUDE_CONFIG_DIR` directory, and when they start after the sign-in.